**Can I show one generic "something broke on Anthropic's side" message for both `server_error` and `access_denied` on my Claude Platform OAuth redirect?**

That message would be wrong for one of them, so handle the two separately.

`server_error` does mean a failure at `auth.claude.com`: it failed to process the request. Ask the person to try again.

`access_denied` is about the person on the approval page. Either they declined the request, or they can't approve it. Wording such as "the request wasn't approved" covers both possibilities without assuming they clicked a decline button.

Both values arrive in the `error` query parameter on your redirect URI, together with `error_description`, `state`, and `iss`. Claude Platform OAuth is in beta, and this behavior can change.